**How Claude learns the browser's size**

No width or height is declared when you add `browser_toolset_20260801`, the browser use tool, to a Messages API request. A supported model, for example `claude-haiku-5-5`, works out how large the viewport is from the screenshots in your tool results, which is why their size should not vary. Positions are counted from the rendered page's top-left corner, without any window frame or desktop around it, in the pixel grid of a full-viewport `screenshot`. These units are called viewport pixels.